Until a customer picks a launch date, a hot-air balloon booking assistant on Claude Opus 4.8 has no use for its five-day outlook, and the developer wants it out of sight during early chat.

Mid-conversation tool changes (beta) in the Claude API handle this in two steps. First, the Python code declares the tool up front in `tools[]` with the `defer_loading` flag, which keeps it out of the model's context:

```python
{"name": "get_forecast", "description": "Get 5-day forecast",
 "input_schema": {"type": "object", "properties": {"city": {"type": "string"}}},
 "defer_loading": True}
```

Once the date is chosen, the app appends this system message to `messages[]` to surface the tool:

```python
{"role": "system", "content": [
    {"type": "tool_addition", "tool": {"type": "tool_reference", "name": "get_forecast"}},
]}
```

Because `tools[]` itself never changes, the cached prompt prefix survives the reveal. Either beta header enables additions by reference: `inline-tools-2026-09-15`, or `mid-conversation-tool-changes-2026-07-01`, which is the only one on Bedrock Mantle and Vertex. The feature is not available on Claude Sonnet 5.